**Using `system` to make a subagent previewable**

The `system` prompt of a Claude Managed Agents (beta) subagent can set the order of output that a live preview needs. Previews carry plain assistant text only, so the answer has to be written as a plain assistant message in the subagent's own thread first and reported to the coordinator afterward. In the Python SDK:

```python
worker = client.beta.agents.create(
    name="Changelog writer",
    model="claude-sonnet-5-6",
    system=(
        "Write your full answer as a plain assistant message in your own thread. "
        "Only then report it to the coordinator."
    ),
)
```

The client still opens this worker's thread stream with `event_deltas[]` to receive the text.